**Q: Adding a domain to a Claude Tag bundle, Rust SDK. How? And how do I list them after?**

Both operations live on `client.beta().organization().claude_tag().bundles().domains()`, a beta resource in the Anthropic Rust SDK. Calling `create(DomainCreateParams)` sends a `POST` to `/v1/organizations/claude_tag/bundles/{bundle_id}/domains`, and awaiting it returns the `BetaClaudeTagBundleDomain`. To see the bundle's domains afterwards, call `list(DomainListParams)`, which sends a `GET` to the identical path and returns `Page<BetaClaudeTagBundleDomain>`. The `{bundle_id}` segment means both calls concern one specific bundle.

```rust
// params: DomainCreateParams
client.beta().organization().claude_tag().bundles().domains().create(params).await
```